**Four reporting channels in Claude Code**

Claude Code has several mechanisms that report information out of a session. They carry different content and have different switches, so it pays to keep them apart.

*Telemetry* consists of events about the tool's use. These events leave out user data such as code, file paths and Bash commands.

*Error reporting* has its own variable, `DISABLE_ERROR_REPORTING`. Any non-empty value opts out, `1` being the usual choice. The values `0` and `false` are non-empty too, so they opt out as well, which differs from how most on/off variables behave. The only way to restore error reporting is to unset the variable.

*Feedback* goes through the `/feedback` command and through Claude-drafted feedback. Setting `DISABLE_FEEDBACK_COMMAND` to `1` disables both. The `/bug` and `/share` commands report through the same path and are disabled along with them. Before v2.1.212 those two were aliases of `/feedback`, so the command was disabled under every name. Configurations that use the older variable name, `DISABLE_BUG_COMMAND`, are still accepted.

*Detailed beta tracing* is something you turn on, and it goes to a collector that you name. It adds content-bearing span attributes and a span called `claude_code.hook`. Two variables are needed together:

```bash
export ENABLE_BETA_TRACING_DETAILED=1
export BETA_TRACING_ENDPOINT="https://collector.example.com"
claude
```

The endpoint is your OTLP/HTTP collector, and the address shown is a placeholder. Because this is a beta, interactive CLI sessions additionally need the organization to be allowlisted. Claude Code ignores both variables when they appear in project or local settings.